After a reorganization, a corporate real estate planner must decide how many seats each department gets on each level of the headquarters. Leadership wants to see more than one option, along with evidence that no level is overfilled.

This work is called stack planning in the Robin (Workplace) integration, which connects Claude to the Robin workplace platform. It is available to workplace teams with Robin's planning permissions, so the planner needs those first.

Stack planning shows how a building's desks divide across floors and departments, which gives her the starting picture. She can save stack plans with alternative options, so each proposal for leadership is kept. She can also compare proposed allocations against floor capacity, which answers the question of overfilling. The feature includes a visual stack-plan panel.